**Zoom GraphQL API: schema and learning curve**

The Zoom GraphQL API, in beta, has a mandatory, strongly typed schema, meaning a formal definition of the data and types that it offers. The Zoom REST API treats a schema as optional, with OpenAPI as the format. These descriptions come from the GraphQL reference in the Zoom plugin, a partner-built plugin in Anthropic's knowledge-work-plugins repository, which also rates the learning curve as higher for GraphQL and lower for REST.